The `legal-builder-hub` cold-start interview (anthropics/claude-for-legal) can be paused by saying "pause", "stop" or "let me come back to this". The skill then has Claude write a partial configuration to `~/.claude/plugins/config/claude-for-legal/legal-builder-hub/CLAUDE.md`, with this comment at the top:

```
<!-- SETUP PAUSED AT: [section name] — run /legal-builder-hub:cold-start-interview to resume -->
```

Unanswered fields get `[PENDING]` markers, which are distinct from `[PLACEHOLDER]`. On the next run, Claude offers to pick up or start over and does not re-ask answered questions.